**Reading a session's event stream in Claude Managed Agents**

Once an agent runs on Claude Managed Agents (beta), the client learns about its work through events. In the Python SDK, `client.beta.sessions.create()` starts a session and `client.beta.sessions.events.stream()` delivers its events. Over HTTP these are `POST /v1/sessions` and `GET /v1/sessions/{session_id}/events/stream`, and in the CLI they are `ant beta:sessions create` and `ant beta:sessions:events stream`. Together they replace a hand-written agent loop.

Three event types need careful handling.

`agent.message` carries the agent's text. If you came from the Claude Agent SDK and used output styles or slash commands, apply them in your client after this event arrives or before you send `user.message`. The SDK's `max_turns` option also becomes client code: you count the turns.

`agent.thinking` has no text. On some models, such as Claude Opus 5.5, longer text written between tool calls might arrive as this event instead of `agent.message`, so it doesn't reach you. If users see these progress updates, prompt the agent to keep each to a short sentence.

`session.status_idle` means that the agent has nothing more to do. Check it for a refusal in two places, `stop_details` and `stop_reason`:

```python
with client.beta.sessions.events.stream(session.id) as stream:
    client.beta.sessions.events.send(
        session.id,
        events=[{"type": "user.message", "content": [{"type": "text", "text": task}]}],
    )
    for event in stream:
        match event.type:
            case "agent.message":
                print("".join(b.text for b in event.content if b.type == "text"))
            case "session.status_idle":
                if (event.stop_details and event.stop_details.type == "refusal") or (
                    event.stop_reason and event.stop_reason.type == "refusal"
                ):
                    print("The turn was refused.")
                    break
                if event.stop_reason and event.stop_reason.type == "end_turn":
                    break
```

Either field having the type `refusal` marks the turn as refused. Be aware that a refusal that gives no details can look like an ordinary end of turn.